Callers make their own choice about thinking that fails the prefix check, the Claude API test for changed history on models with preserved thinking. One such choice is `"drop_block"`. That decision survives a trip through your library, proxy or gateway only if you relay the parts of the request that carry it without editing or filtering them. Those parts are the `anthropic-beta` header and the `thinking.block_binding` field, and both should arrive as sent.